HTTP status 403 from Claude Platform on AWS, the Anthropic-operated service with AWS IAM access control, points to two things worth checking. One is a wrong `workspace_id`, the value that routes requests to your Claude workspace. The other is a missing IAM action on the principal making the call. The status itself proves that the request reached the server. A missing region or missing `workspace_id` looks different in the SDKs: the client throws at construction time and sends nothing.